**I'm new to Anthropic's commercial-legal plugin. Once it finishes reviewing a vendor agreement, how do I know what to do next? Does it choose for me?**

The lawyer chooses. The `vendor-agreement-review` skill tells Claude to end the review with a next-steps decision tree, a set of options laid out according to the `## Outputs` section of the plugin's CLAUDE.md file. As the skill puts it, "The tree is the output; the lawyer picks."

Five default branches exist: draft the X, escalate, get more facts, watch and wait, and something else. They are "a starting point, not a lock-in", and Claude is told to customize the options to what the skill just produced.